**Q: First run of the long-horizon coding agent demo finished normally. Second run was marked complete in about 7 seconds. Why?**

A: A stale `agent_state.json` is the cause that LEARNINGS.md, in the archived repository anthropics/riv2025-long-horizon-coding-agent-demo, gives for this pattern. The earlier session had written `desired_state: "pause"` to that file on EFS (Amazon Elastic File System), which persists across container restarts. On the re-run, two components reacted to the old value. The `claude_code.py` subprocess found the stale state, entered `_handle_pause_mode()` and blocked. Meanwhile the outer loop in `bedrock_entrypoint.py` read "pause" after its 5-second startup delay and called `release_github_issue()`, which marked the GitHub issue `agent-complete`. The elapsed time was ~7 seconds.